No API keys are required to reach an Atlan data catalog from Claude Code. Access is authenticated with OAuth 2.1 instead, and the user signs in through a browser-based login flow. Behind the connection sits the Atlan MCP server, which powers the catalog tools that Claude Code calls. This arrangement belongs to the Atlan plugin, a data catalog plugin in the Claude plugin marketplace.